**Can a lead agent in Claude Managed Agents farm out subtasks or ask a second model for advice? If so, how much visibility and control do I keep?**

It can do both through multiagent orchestration. The agent of a session can hand work to other agents in two forms, as subagents or in workflows, and it can also consult an advisor model.

Your handle on all this is the session thread. Every agent in a multiagent session works in a session thread, and you can perform four operations on threads: list them, stream them, interrupt them and archive them. If a lead agent delegates research and drafting to two subagents, for instance, you can stream one agent's thread and interrupt the other's.